An impossible percentage, or a negative figure where a positive one belongs, counts as an obviously wrong value in a Leveraged Buyout (LBO) model and should not be present. The same review asks whether key outputs lie in reasonable ranges for the kind of analysis, whether trends make sense, and whether numbers are a reasonable order of magnitude. Grouped as logical sanity checks, these items end the verification checklist of the lbo-model skill, found in the model-builder plugin of the anthropics/financial-services repository.